On submission day, a bidder discovers that form SF-33 requires a wet signature, and the director is away from town. A well-written technical approach does nothing to solve the problem. This scenario is the bad example in the gotchas file of grant-rfp-writer, a skill in Anthropic's small-business plugin, and the fix it gives is to treat getting signatures as an ordinary task whose timing is worked out backwards from the submission deadline.